Priya, a journalist who codes her own tools, wants a sidebar listing the pages her Claude API script found online, each with a headline, a link and an age. She also needs to send those same items back in later requests.

Each search hit in the Claude API beta Messages reference is a `BetaWebSearchResultBlock` with `type: "web_search_result"` and four fields: `encrypted_content` (string), `page_age` (string or null), `title` (string) and `url` (string). Her sidebar reads `title` and `url`, and it must cope with `page_age` being null.

The input form is `BetaWebSearchResultBlockParam`. It carries the same type and the same fields, with one difference: `page_age` is optional there, so she may leave it out. `encrypted_content`, `title` and `url` are not marked optional, so she includes all three.